**New to proxies here. Claude Code goes through our proxy, but a few hosts should be reached directly. How do I exempt them?**

List them in the `NO_PROXY` environment variable. It holds the domains and IP addresses that Claude Code sends requests to directly, bypassing the proxy. It complements `HTTP_PROXY` and `HTTPS_PROXY`, the variables that name the proxy server for network connections.

On macOS, Linux, or WSL, export it before launching Claude Code, as in this example with a placeholder domain:

```bash
export NO_PROXY="internal.example.com"
claude
```

A variable set this way lasts for the terminal session. For it to apply each time `claude` runs, add it under the `env` key in a `settings.json` file.